When cost is a particular concern for an agent that operates a computer, sending images at 1366×768 or 720p lowers the expense while performance remains strong. Effort settings are a second thing to experiment with: effort is the parameter that balances capability against speed and cost, and varying it can adjust the model's behavior. Both levers apply to computer use with Claude Opus 4.8, and tests run on your own use case are the way to find the best combination.